**Scores from a prompt evaluation pipeline**

A prompt evaluation pipeline runs automated tests on a Claude prompt and returns measurable scores. The scores tell the developer how well the prompt handles a variety of inputs. This is objective data about performance, and it takes the place of gut feelings or limited manual testing as the basis for judging the prompt.